**Comparing /channel-report, video-insights and video-analyst**

Three parts of the Windsor.ai for YouTube & Video plugin for Claude deal with how a YouTube channel is performing. They differ in scope and in the kind of work they are meant for.

| Part | Purpose | Coverage |
|---|---|---|
| `/channel-report` | A command that produces a YouTube channel report | Views, watch time, subscribers gained and lost, and the top videos of the last 30 days |
| `video-insights` | Reporting on YouTube channels through Windsor.ai | Includes daily views, watch time, average view duration, likes, comments, shares, subscribers gained and lost, and top videos by views, watch time or engagement |
| `video-analyst` | A YouTube analyst for Windsor.ai | Multi-step work on the user's YouTube channels |

The plugin as a whole reports a set of daily channel metrics: views, watch time, average view duration, likes, comments, shares, and subscribers gained and lost. It also ranks top videos, with views, watch time or engagement as the ranking measure. The description of `video-insights` names every one of these items.

The description of `/channel-report` is shorter. It lists views, watch time and subscriber gains and losses, and it adds the top videos over a stated window, the last 30 days.

By contrast, `video-analyst` is described by the problems it takes on. One example is diagnosing a drop in views or watch time. Another is finding which topics, formats and traffic sources drive growth.